TooFrequentCall is canvas subscribe fail reason 6 in the Windows example of the Zoom plugin's Video SDK skill. It means subscription calls are being made too frequently, and the fix the example gives is to add `Sleep(200)` between calls. The example's `onVideoCanvasSubscribeFail` callback prints that advice when it receives this reason.

```cpp
case ZoomVideoSDKSubscribeFailReason_TooFrequentCall:
    std::cout << "Calling too frequently - add Sleep(200)" << std::endl;
    break;
```